Ingrid maintains a dashboard for an events agency that collects results from attendees' connection tests. Some tests never finish, and the results that do arrive have fields that differ from what the documentation describes.

The tests run on the Zoom Probe SDK, Zoom's web diagnostics kit. The fast decision tree in the Probe SDK runbook of the partner-built Zoom plugin, found in Anthropic's knowledge-work-plugins repository, links each symptom to a likely cause.

An incomplete network diagnostic points to a timeout, domain or config mismatch. Ingrid reviews those three, including the `config` passed in `startToDiagnose(jsUrl, wasmUrl, config, statsListener)`.

A report schema mismatch, where the report's structure is not the expected one, points to version drift between the docs and the installed package. She compares the version she has installed with the docs she has been reading.